**Q: I wrote my click handler for Claude's browser use tool around x/y coordinates, and some calls arrive without them. Are those malformed?**

They are valid. In the browser use toolset (`browser_toolset_20260801`), the `left_click` member takes a `target` in one of two forms. One is an element reference, a label such as `ref_3` that came from a `read_page` or `find` result: `{ "type": "ref", "ref": "ref_3" }`. The other is a viewport coordinate with `x` and `y`.

Your executor, the code driving the browser, has to support both. This Python stub shows the branch:

```python
def click(target):
    if target["type"] == "ref":
        return f"clicked {target['ref']}"
    return f"clicked at ({target['x']}, {target['y']})"
```

Call it with the `target` value from the block's `input`, and add your browser automation's click to each branch.